A fitness app's weekly summary deployment gets rejected with `refusing to apply`. The developer asks around and finds that no one edited or paused it.

An old CLI may be the cause. `ant apply`, the command that manages Claude API resources from files, refuses resources changed outside those files. Some older versions mistake the `async_tools` field in the deployment response for such an edit, and so block a deployment that is untouched. Updating to CLI version 2.18.0 or later avoids this false alarm.

Refusals can still happen after the update. Starting with 2.18.0, `ant apply` refuses a deployment that has been paused or unpaused since it was last applied, even when the server did the pausing after a failed run. In that case the developer verifies that nobody else changed the resources, then passes `--force` for that single apply.